**Which outside scripts and fonts can a published Claude Code page use?**

When Claude Code publishes session output as a web page on claude.ai, the page may pull in JavaScript from cdnjs, unpkg, Plotly, jQuery, Tailwind, or jsDelivr. On jsDelivr, only selected paths are allowed, `/npm/` among them. Typefaces can come from Google Fonts. That list of six script hosts is set by the strict Content Security Policy, or CSP, that applies to every Claude Code artifact, which is the name for these published pages.